When no group's workflow clearly needs Claude to write into a system, or when the risk owner who approves write grants is not comfortable with it, an organization running Claude Enterprise can still let Claude fetch documents and search records there. It grants that access to the groups that do their work in that system and leaves write access off. Most organizations end up here for their connectors (Claude's links to other applications), with the option known as read-only access scoped to the groups whose work lives in the system.